When an earnings update has room to spare, it can add a peer comparison (provided peers have reported), guidance versus Street, cash flow metrics, or balance sheet highlights that are notable. Those extras sit beside mandatory charts: a P/E or EV/EBITDA view with historical range, current and fair value multiples; a bar chart of old against new fiscal-year estimates; a waterfall or table explaining variance from estimates; and a stacked bar or table of revenue by segment or geography, current quarter versus a year earlier, with growth rates. Step 12 of the earnings-analysis skill in Anthropic's earnings-reviewer plugin specifies both groups.